Suppose an agent built on the Claude API has a tool that updates rows in a database. Replaying one of that agent's typical requests as a test could cause the tool to run and alter real data, and the replay is billed like any other call. A scratch environment is the safeguard when a request's tools change state. This caution applies to the cache probe, the script that submits a byte-identical pair of requests to find out whether prompt caching works. Approval comes before any run of it.